Most chats in Devon's home-repair advice app end after a few questions, but some run very long. He'd like summarizing to begin only once a conversation has some size, and well before it runs out of room.

The setting for this is `min_tokens_to_init` in `InstantCompactingChatSession`, a Python class from the Claude Cookbook recipe "Session memory compaction" (Anthropic SDK, `claude-sonnet-4-6`). It is the number of tokens needed to trigger the initial creation of session memory, the summary of the conversation. The default is 7500. Unlike traditional compaction, which summarizes while the user waits, this creation happens proactively in the background. The class checks it like this:

```python
def _should_init_memory(self) -> bool:
    return (
        self.session_memory is None
        and self.current_context_window_tokens >= self.min_tokens_to_init
    )
```

Devon's short chats stay below the threshold and never trigger a summary.